**Q: Rerunning QC with different settings is normal with single-cell-rna-qc, right?**

Right. Anthropic's single-cell-rna-qc skill, found in the bio-research plugin of the knowledge-work-plugins repository, recommends iterating on single-cell RNA-seq quality control if needed. Its reasoning is that QC parameters may need adjustment for the specific experiment or tissue type. With the skill's `scripts/qc_analysis.py` pipeline, the adjustable settings include `--mad-counts`, `--mad-genes` and `--mad-mt` (MAD, or median absolute deviation, thresholds for counts, genes and mitochondrial percentage), `--mt-threshold` (a hard mitochondrial percentage cutoff) and `--min-cells` (the gene filtering threshold). The `--help` flag shows the current defaults.